A visual summary of a Qase project's quality over a day, a week, two weeks, a month, a sprint or a custom date range is available from Quality Supervisor, a plugin in the Claude marketplace. The period is the user's choice, and the result is a styled HTML report card called the "Quality Pulse." It is built by the component named `reporting-quality-pulse`.